A team running an insurance-claims assistant on the Claude API pasted its whole procedures manual into every prompt. To save money, they plan to put the manual behind a lookup tool so the model fetches only the sections it wants. This pattern is called progressive disclosure: the prompt prefix shrinks, and context loads on demand.

The input count per request will fall, but the cost per finished claim may not. When context is deferred, the model can spend extra discovery turns fetching material it used to read inline. On Anthropic's cookbook workload, wrapping the manual in a tool cost the same as the configuration with an explicit prompt-cache breakpoint, and accuracy went down.

The team should run both versions against its eval and compare cost per completed task alongside accuracy, then keep the lookup tool only if those results support it.